A developer at a property-management firm built a dispatcher bot whose prompt says it must never reply to tenants and must always hand the message to a specialist. He is now moving the first specialist's work into that dispatcher, and the old instruction stands in the way.

Step 3 of the skill in Anthropic's single-agent-loop-kit addresses this directly. Folding means turning a subagent into a skill and tools inside the main agent, and the first fold also turns the router into that main agent. From then on it may answer the user and call tools itself, so its "never answer, always delegate" rules are removed.

The kit treats this removal as part of the same change as the fold, scored in the same eval run. The developer deletes those router rules alongside the fold itself and measures both together rather than as two separate variants.